**Q: Is the executive summary in a hillclimb report written once at the end? And where is the winning variant recorded?**

It is not a one-time write-up. The text lives in `summary.narrative` in the hillclimb v2 `state.json`, the file that is rendered into `report.html`. It is a model-authored running executive summary in markdown. It gets rewritten after every round and is eventually finalized as a 4-part summary.

The best variant is recorded next to it, in `summary.best_variant`, which holds a variant id such as `"v1"`:

```ts
summary?: {
  narrative?:    string,  // markdown
  best_variant?: string,  // variant id
}
```

Both fields are optional, as is the `summary` object that contains them.